# Decision guide: which Zoom Video SDK object leads to the feature you need

Features in the Zoom Video SDK for Windows are reached by navigating between objects, beginning at `IZoomVideoSDK`. The singleton hierarchy guide in the Zoom plugin of Anthropic's knowledge-work-plugins repository closes with the advice to "navigate to helpers for YOUR streams, navigate to users for THEIR streams." The cases below apply that advice and add its exception. The first three routes are the guide's deepest paths, each at the maximum depth of 5.

**If you need to list the cameras,** go through a helper. The route is `IZoomVideoSDK` → `getVideoHelper()` → `getCameraList()` → `IZoomVideoSDKCameraDevice` → `getDeviceId()`.

**If you need raw frames of your own video,** go through the session to the local user: `IZoomVideoSDK` → `getSessionInfo()` → `getMyself()` → `GetVideoPipe()` → `subscribe(delegate)`. The session is available only after joining. Earlier, `getSessionInfo()` returns `nullptr`, so this route should wait for the `onSessionJoin` callback.

**If you need to display a remote participant's video,** go through the session to that person's user object: `IZoomVideoSDK` → `getSessionInfo()` → `getRemoteUsers()` → `user->GetVideoCanvas()` → `subscribeWithView()`.

**If you need to display a remote screen share,** do not navigate from the user at all. A call to `user->GetShareCanvas()->subscribeWithView(...)` does not work for a remote share. Take the `IZoomVideoSDKShareAction` that the SDK passes to the `onUserShareStatusChanged` callback and subscribe through it.